**Decision Guide: Can a Team in Asia or the Middle East Use Claude?**

Whether a person can access Claude depends on whether their location is one of Claude's supported locations. Start from the region where the team works, then look for the exact country.

**If the team is in the Middle East,** the answer is yes for twelve locations. On the Arabian Peninsula these are Bahrain, Kuwait, Oman, Qatar, Saudi Arabia and the United Arab Emirates. Iraq, Israel, Jordan, Lebanon, Palestine and Türkiye (Turkey) complete the group.

**If the team is in the Caucasus or Central Asia,** eight countries qualify. Armenia, Azerbaijan and Georgia make up the Caucasus side. Kazakhstan, Kyrgyzstan, Tajikistan, Turkmenistan and Uzbekistan make up the Central Asian side.

**If the team is in South Asia,** Claude is accessible in India, Pakistan, Bangladesh, Nepal, Bhutan, Sri Lanka and the Maldives.

**If the team is in East Asia,** look for Japan, South Korea, Taiwan or Mongolia, all of which are supported.

**If the team is in Southeast Asia,** access covers the mainland countries Cambodia, Laos, Thailand and Vietnam, along with Brunei, East Timor, Indonesia, Malaysia, the Philippines and Singapore.

A distributed team needs one check per country. A group with engineers in Dubai, Tashkent, Colombo and Hanoi would confirm the United Arab Emirates, Uzbekistan, Sri Lanka and Vietnam, and each of the four is a location where Claude is available.